Aaron is a platform engineer hosting Claude Code runners on his company's own machines. He has two problems. Restarts send a termination signal while people are mid-session, and the company's outbound proxy demands a new credential for each connection.

Claude Code 2.1.238 added options to `claude self-hosted-runner` for both. The first handles shutdown:

```bash
claude self-hosted-runner --defer-shutdown-max-min <minutes>
```

On SIGTERM, the runner keeps serving attached sessions, parks what is left after that many minutes, and then exits. Aaron replaces `<minutes>` with the grace period he wants.

For the proxy, the same version added `--proxy-authorization-command` and `--proxy-authorization-file`. They are meant for egress proxies, which handle outbound traffic, that require a freshly issued `Proxy-Authorization` header on every connection.